"Defer on § 101 calls" is a guardrail in the `/ip-legal:invention-intake` skill, in the ip-legal plugin of Anthropic's claude-for-legal repository. Section 101 is the US standard for patent subject-matter eligibility. The skill tells Claude to flag anything borderline under Alice/Mayo analysis for specialist review instead of deciding it. Its stated reason is that § 101 is where practitioners routinely disagree and where a non-specialist's confident call ages badly.